The tradeoff levers on Claude Platform set where a single model sits between cost and intelligence. There are five: model choice, effort, re-running failures at a higher setting, budgets and caps, and an elapsed-time clock. If the model in use has a newer version, test that upgrade first. If it does not, begin with an effort sweep on the current model.